**Rust dev. I ran `cargo add anthropic` and want Claude Platform on AWS. Separate crate, or what? And how do I authenticate?**

AWS support comes from the `aws` feature on the `anthropic` crate. Add it together with Tokio:

```bash
cargo add anthropic --features aws
cargo add tokio --features macros,rt-multi-thread
```

The Claude Platform on AWS client is `aws::Client`, currently in beta. You can give it credentials in three ways, listed from highest precedence to lowest:

- `Auth::ApiKey` sends an `Authorization: Bearer` header.
- `Auth::provider()` plus `aws_credential_types::Credentials` signs with SigV4 (AWS Signature Version 4) using an access key and secret.
- `Auth::Profile` signs with SigV4 using a named AWS profile.

Set the region with `.region()`. Without it, Rust tries `AWS_REGION`, `AWS_DEFAULT_REGION` and then your AWS config file.